**Sending a heartbeat or stopping self-hosted work from Go**

Two POST requests act on a single item of an environment's self-hosted work: one sends a heartbeat and one stops the work. Their Claude API paths are /v1/environments/{environment_id}/work/{work_id}/heartbeat and /v1/environments/{environment_id}/work/{work_id}/stop. The results have different Go types, `*anthropic.BetaSelfHostedWorkHeartbeatResponse` for the heartbeat and `*anthropic.BetaSelfHostedWork` for the stop. In the Anthropic Go SDK, call the beta methods `client.Beta.Environments.Work.Heartbeat` and `client.Beta.Environments.Work.Stop` with the work ID.

```go
// hbParams is an anthropic.BetaEnvironmentWorkHeartbeatParams
hb, err := client.Beta.Environments.Work.Heartbeat(ctx, workID, hbParams)

// stopParams is an anthropic.BetaEnvironmentWorkStopParams
work, err := client.Beta.Environments.Work.Stop(ctx, workID, stopParams)
```